**The `plugins` map in an `allowedPluginMarketplaces` entry**

`plugins` is a name-to-value object that sets installation for single plugins of one marketplace in Claude Desktop on 3P (third-party deployments). Its keys are the plugin names from `marketplace.json`, capitals included, and `*` stands for all the others. It works only when the `allowedPluginMarketplaces` entry has `installationPreference` set to `by_plugin`. Otherwise the entry is dropped. Update all devices first, because an older version adds no plugins and keeps those it has.

```json
{
  "source": "github",
  "repo": "example-org/plugins",
  "installationPreference": "by_plugin",
  "plugins": { "Old-Helper": "not_available", "*": "available" }
}
```